Priya had just joined a team that builds on ThoughtSpot, and she spent her first week jumping between browser tabs to look things up in the vendor's developer docs. She wondered whether she could do that searching from Claude.

The Claude marketplace lists a plugin for this purpose called ThoughtSpot Spottercode. Its listing describes it as "ThoughtSpot developer documentation — search Visual Embed SDK, REST API v2, and developer guides." Those are the three bodies of material it covers: the Visual Embed SDK, which is used to embed ThoughtSpot content in web applications; version 2 of the ThoughtSpot REST API; and the developer guides.

To get it, Priya opens the plugin's page at claude.com/marketplace/plugins/thoughtspot-spottercode and uses the "Add to Claude" link, which opens in a new tab.